**Qt vs GTK: video rendering for Zoom apps**

The Qt vs GTK comparison in the Zoom plugin's "SDK Wrappers and GUI Integration" guide (Anthropic's knowledge-work-plugins repository) includes a row on video rendering in Linux Zoom SDK desktop apps. It gives QPainter / QImage for Qt and SDL2 / Cairo for GTK. The guide's samples follow this split: the Qt code converts each YUV frame from the SDK into a `QImage`, and the GTK code passes YUV data to an SDL2 texture with `SDL_UpdateYUVTexture`.